# Worked Example: Preparing a Product Launch with the IP Counsel Plugin

Suppose an in-house IP counsel is preparing a software product for launch under the proposed name APEXLEAF, using `ip-legal` from Anthropic's claude-for-legal repository.

She begins with the name:

```
/ip-legal:clearance "APEXLEAF"
```

The clearance skill performs a knockout search and a first pass on likelihood of confusion. She receives a list of knockout hits, an analysis of the confusion factors, and flags for attorney review. None of this is a go/no-go answer, so the decision stays with her.

Next comes freedom to operate (FTO), meaning whether another party's patent blocks the product. Running `/ip-legal:fto-triage` flags references that an attorney should read before launch. An engineer has also submitted an invention disclosure, so she runs `/ip-legal:invention-intake`, a first-pass patentability screen covering novelty, obviousness, §101, bar dates, detectability and strategic value.

Because a contractor wrote part of the code, she passes the agreement to `/ip-legal:ip-clause-review`. That skill reviews IP clauses in contractor agreements, licenses, MSAs (master services agreements) and SOWs (statements of work). She then points `/ip-legal:oss-review` at the repository, and it compares the open source licenses there with her practice's OSS policy.

Five connectors configured in the plugin's `.mcp.json` are available to support such work. Solve Intelligence offers patent and non-patent literature search, SEP technical standards, prior art and claim analysis. CourtListener supplies U.S. court opinions, PACER dockets and citation verification. Descrybe handles primary law research by concept or wording, citation treatment and quoted-language verification. Slack and Google Drive complete the set.